Twenty Claude models can be used from Apple's Foundation Models framework in Swift: `claude-fable-5-2`, `claude-mythos-5-2`, `claude-fable-5-1`, `claude-mythos-5-1`, `claude-fable-5`, `claude-mythos-5`, `claude-mythos-preview`, `claude-opus-5-6`, `claude-opus-5-5`, `claude-opus-5`, `claude-sonnet-5-6`, `claude-sonnet-5-5`, `claude-sonnet-5`, `claude-haiku-5-5`, `claude-haiku-4-5-20251001`, `claude-opus-4-8`, `claude-opus-4-7`, `claude-opus-4-6`, `claude-sonnet-4-6` and `claude-opus-4-5-20251101`. Together these API model IDs form the supported list of the Claude for Foundation Models package, whose status on the Claude API is beta.